**WeWeb plugin: backend workflow tools**

WeWeb's plugin in the Claude marketplace, built for working on WeWeb projects using Claude, lists four tools for creating backend workflows:

```
createApiBackendWorkflow
createEventTriggerBackendWorkflow
createInternalBackendWorkflow
createMiddlewareBackendWorkflow
```

Each name follows the same pattern, starting with "create" and ending in "BackendWorkflow". The middle part gives the kind of workflow: API, event trigger, internal or middleware.